Rosa maintains a setup script for new laptops at a small design agency. She wants Claude Code add-ons installed as part of that script, but so far she has only managed them by opening a session and clicking through a panel.

Claude Code offers two ways to run plugin commands. Inside a session, she types `/plugin` or `/reload-plugins`. Outside a session, from a shell or a script, she runs `claude plugin <subcommand>`, and these shell subcommands install and manage plugins without opening the `/plugin` panel. The shell form is the one her script needs:

```bash
claude plugin install formatter@my-marketplace
```

If she types the plural by habit, it still works, because `claude plugins` is an alias for `claude plugin`.